**Isn't fast mode in Claude Code just another name for turning the effort level down?**

No, they are separate settings that speed things up by different means. Fast mode leaves model quality unchanged and cuts latency, and you pay for that with a higher cost. Lowering the effort level makes responses arrive sooner because the model spends less time thinking, which can reduce quality on complex tasks.

So the tradeoff is money with fast mode and possibly quality with lower effort. You don't have to choose only one: on straightforward tasks, running fast mode together with a lower effort level gives the maximum speed.